An empty `header_names` after moving an Anthropic OpenTelemetry destination to a different scheme, host or port means that the API removed all of its request headers. They stay missing until the header version number changes, because only then does the Anthropic Terraform provider resend them. To avoid the loss, either replace the resource with `terraform apply -replace` or change the version in the same apply as the URL. The arguments involved are `endpoint_url` and `headers_wo_version` on `anthropic_beta_telemetry_destination`.